**Editing a Claude custom connector**

Editing a custom connector, Claude's link to a remote MCP (Model Context Protocol) server, is done in two steps: remove the connector first, then add it again with the updated details. For your own connector, removal is the "Remove" item in its three-dot menu. An organization's connector on a Team or Enterprise plan is removed in Organization settings > Connectors.